# Questions and Answers on Writing Hookify Patterns

**Where does a pattern go?**
In Anthropic's hookify plugin, a single-pattern rule is a markdown file whose frontmatter has the fields `name`, `enabled`, `event`, `pattern` and `action`, followed by the message to display. A typical combination is `event: bash`, `pattern: rm\s+-rf` and `action: block`.

**Where is that file saved?**
Rule files belong in the `.claude/` directory under the name `hookify.<name>.local.md`. The command `/hookify Warn me when I use rm -rf commands`, for instance, produces `.claude/hookify.warn-rm.local.md`.

**Which regex dialect applies?**
Hookify uses Python regex syntax. Write `\s` for whitespace, `\.` for a literal dot, `|` for OR as in `(foo|bar)`, and `.*` to match anything.

**What do real patterns look like?**

- `rm\s+-rf` matches `rm -rf /tmp`.
- `console\.log\(` matches `console.log("test")`.
- `(eval|exec)\(` matches `eval("code")`.
- `chmod\s+777` matches `chmod 777 file.txt`.

**Can one pattern catch several things?**
Yes, with `|`. The hookify README's `warn-debug-code` rule joins three alternatives:

```markdown
---
name: warn-debug-code
enabled: true
event: file
pattern: console\.log\(|debugger;|print\(
action: warn
---

🐛 **Debug code detected**

Remember to remove debugging statements before committing.
```

The dot and the opening parentheses are escaped so that they match literally. Because the action is `warn`, Claude receives the reminder to clear out debugging statements before committing but is still free to proceed.